Because her permissions and hooks already live in `settings.json`, Ingrid, a backend developer, added her issue tracker connection to the same file. The connection never shows up in any session.

The connection is an MCP server, and she put it under an `mcpServers` key. Claude Code's `settings.json` does not read that key, so servers added there never appear.

There are two correct places, depending on scope. For a project server, she defines it in `.mcp.json` at the repository root, where `mcpServers` is the right key. For a user-scoped server, she adds it from the shell with the command below, supplying her server's details:

```bash
claude mcp add --scope user
```

Afterward, `/mcp` inside a Claude Code session lists the connected servers and their status.